`BetaDeletedConnectorRequestBlock` is the object that the Claude API's Delete Connector Request Block endpoint returns with HTTP 200 on success. It has two fields. `type` is always `"connector_request_block_deleted"`, and `directory_connector_id` is the ID, prefixed `mcpd_`, of the directory connector whose block was removed.

```json
{
  "directory_connector_id": "directory_connector_id",
  "type": "connector_request_block_deleted"
}
```

The ID above is a placeholder. The endpoint belongs to the beta Connectors API, which serves only Claude Enterprise organizations that do not have HIPAA readiness enabled.